**Q: My impression is that the Claude for Nonprofits plugin handles grant writing but nothing on the people side, like hiring or finding board members. Correct?**

No, it handles both. The Claude for Nonprofits plugin has a skill area called "your team," which covers job posts and interview guides, onboarding for new hires, answers to HR policy questions, and board recruitment. Its fundraising area also reaches further than grant writing: it includes funder and grant research, proposal writing, grant reporting, and donor and funder relations. These are two of the four areas covered by the plugin's 14 skills. The remaining two are marketing and "knowing your organization."